A new Zoom access token is requested only when Redis has none cached, in the Server-to-Server OAuth pattern shown by the partner-built Zoom plugin in anthropics/knowledge-work-plugins. Each call to a protected route, `GET /api/users` for instance, triggers the cache lookup. A freshly obtained token is stored with a TTL (time to live) 10 seconds shorter than the `expires_in` value that Zoom returns:

```javascript
await redis.setex('access_token', expires_in - 10, access_token);
```

The middleware that performs the lookup and, on a miss, fetches and caches the token is named `tokenCheck`.